The egress gateway of self-hosted Claude Managed Agents on Kubernetes has two values to review when upgrading from 0.17.0 or earlier. Set `egress.gateway.resources.limits.memory` to `1Gi` if you pass `--reuse-values` or if the sandbox values file has a lower limit; with less, the gateway can run out of memory and cut off sandboxes. In `egress.gateway.internalCIDRs`, delete IPv6 entries, because the chart refuses them. Also confirm that the gateway reaches the Kubernetes API, DNS, and your server without that list.